Whether Anthropic is sending deliveries to an organization webhook endpoint can be read from one value on the endpoint object in the Claude API. That value is either `"disabled"` or `"enabled"`, with no third option. Organization webhook endpoints are in beta behind the `webhooks-2026-10-07` beta header, and the response to `POST /v1/organizations/webhooks` carries this value in the `state` field, typed as `BetaOrganizationWebhookEndpointState`.